Adaeze, a choir director, is filling in a flat venue booking form and wonders whether she can change the size and color of the typed answers or must accept whatever appears.

Both are adjustable in the `fields.json` format that FORMS.md defines for the PDF skill in the research-agent demo of Anthropic's `claude-agent-sdk-demos` repository. Each field has an `entry_text` object. Its `text` value is added to the PDF as an annotation at the location of the `entry_bounding_box`, the rectangle marking the answer area. `font_size` is optional and defaults to 14. `font_color` is optional, uses RRGGBB format, and defaults to `000000`, which is black.

```
"entry_text": {
  "text": "Johnson",
  "font_size": 14,
  "font_color": "000000"
}
```

If Adaeze leaves out both optional keys, her answers appear in black at size 14.